`end_turn` is not an exit signal for a Claude API loop with async tools while a call is still running. An async tool is a slow tool call answered right away with `status: "running"`. The loop stays alive past `end_turn` because it still has to send that call's result. You write this loop by hand, since the SDK tool runner (beta) doesn't support async tools.